**Two inputs for which `schema_enforcement_failed` can persist**

`schema_enforcement_failed`, the Claude API stop reason for a structured outputs mismatch on models later than Claude 5.5, might survive further resends in two situations. In one, the input has no value for something the schema requires. In the other, the input is a case that the schema can't express. Don't drop a request like this. Log it, or pass it to a person.